**When a thread doesn't follow, or the switch is missing**

A Cowork project thread that opened a pull request and then doesn't react to it may belong to an organization set up for HIPAA. There, following starts only on the user's request or after the user turns on **Auto-fix pull requests**. A user who can't find that switch in Claude Desktop's **Settings** may be in an organization that turned off the Code tab; asking Claude in the thread to stop following is the alternative. Pull request following needs the GitHub connector, the project coordinator, and Claude Desktop deployed with the organization's own model provider.